**A colleague told me the numbers from MoSPI in Claude come straight from the Indian government. Is that right?**

Your colleague's account matches what the MoSPI listing in the Claude marketplace says. According to that listing, all data comes directly from the Ministry of Statistics and Programme Implementation (MoSPI), Government of India, and it arrives via the eSankhyiki portal. The claim names two things: the ministry as the origin and eSankhyiki as the channel. The listing applies the word "all," so the statement covers every dataset that MoSPI's MCP server connects AI assistants to, whether the subject is GDP, inflation, employment, health or trade.